Tomás, a data engineer, sees Claude Code retrying again and again during a busy afternoon. He starts searching the web for a status page, unsure which one applies, since he uses the Anthropic API at home and a gateway at work.

Claude Code tells him where to look. As of v2.1.198, the tip that normally accompanies the spinner is hidden during retries. When the failure is a 529 overload and the error reason has been revealed, the line under the retry countdown names the place to check service status. On the Anthropic API, that place is `status.claude.com`. On other configurations, it is the provider or gateway host named in the message.

For most errors the label reads `API error` until the third attempt, so Tomás may have to wait for the reason to show before the status pointer appears.